**Q: At what moment does Claude Platform on AWS check that my customer-managed key is usable? And is the API the only route?**

The check happens on attachment. A CMEK (customer-managed encryption key) external key is validated when it's attached to a workspace, and this platform has no external-key validate endpoint to call beforehand. Treat the attach step as the validation step in any automation. You have two routes for the work: the external-key endpoints of the Admin API, reached through Amazon's gateway with requests signed by your AWS credentials, or the Claude Console, which can register and attach keys as well. Admin API keys and OAuth tokens aren't accepted for the API route.